**Q: I have a product page and want one ad from it. What's the sequence in the QuickDesign CLI?**

Use the `ad-creator` group, which the QuickDesign CLI calls Smart Ad Creator. Three commands cover a single ad:

- `concepts [--human]` lists the available concept slugs, the short identifiers that you pass to `--concept`.
- `analyze <product-url>` extracts the product name, images, features and audience from the page.
- `generate --product-url --concept <slug> [--brand-kit] [--wait] [-o path]` runs an asynchronous job for one concept.

Listing the concepts first gives you a valid slug for `generate`.

```bash
quickdesign ad-creator concepts --human
quickdesign ad-creator analyze <product-url>
```

On `generate`, the `--brand-kit`, `--wait` and `-o path` flags are optional.